**Tail end of a big MCP tool result seems to be missing from the session. Self-hosted Claude Managed Agents. Expected?**

It can be. A session keeps at most `mcp.max_result_bytes` bytes of one MCP tool result, and the server drops the rest. Check what your deployment sets, either in the settings file or through `CMA_MCP__MAX_RESULT_BYTES`. The default is `8388608` (8 MiB), and the smallest value allowed is `1024`.

If someone lowered it, raising it back lets the session keep more. There is a ceiling that the setting can't move: the server refuses any MCP response over 8 MiB, even when `mcp.max_result_bytes` is higher than that.